**Design review tomorrow. Which Idira SWA situations change how we register issuers for Claude's Workload Identity Federation?**

Two situations affect the federation issuer, the record in the Claude Console that holds your issuer URL.

The first is reachability. `discovery` mode needs a public issuer, so if Anthropic can't reach your Idira Secure Workload Access (SWA) issuer, that mode is out. Give Anthropic your public keys through another JWKS source mode. To test this, request the OpenID Connect discovery document from outside your network with no credentials.

The second is having more than one trust domain. Each SWA trust domain has its own issuer URL and its own signing keys, so you register one federation issuer for each. Three trust domains mean three federation issuers.